`top_p` became settable with extended thinking enabled in the Claude API release of May 22, 2025. The parameter controls nucleus sampling in the Messages API, and with extended thinking turned on it could take values between 0.95 and 1. A setting of 0.97 fell inside that range, while a setting of 0.9 fell outside it.